**Q: My project doesn't fit the usual boxes. I believe the Impact Assessment Document in the bio-research plugin lets me define my own metrics. Is that correct?**

That is correct. Page 1 of the Impact Assessment Document, which the Optimization Function Selection skill in Anthropic's bio-research plugin tells Claude to produce, categorizes the project as one of four types: Basic Science, Technology Development, Invention or Custom. A rationale explains why the categorization fits. The page then sets out the optimization function, the pair of metrics by which the project is judged, giving a name and definition for both the X-axis metric and the Y-axis metric. When a custom metric is used, the page adds a further rationale for why standard metrics don't fit.